A Claude Code plugin can remain installed, with its skills, commands, agents, and MCP servers loading, while its mod is stopped. The mod is the JavaScript or TypeScript event-handler code that runs inside Claude Code. This is the state a plugin is in when its mod has been stopped by the `disableAllHooks` setting or by your organization's `allowManagedModsOnly` option.